Your logs show that the smaller Claude model running your agent almost never asks its stronger advisor for help. One available step is to request consultations explicitly in the system prompt, followed by a second round of measurement. The second round is necessary because the prompt may have little effect. For Claude Sonnet 5.5, Anthropic's suggested wording made no clear difference across 20 SWE-bench Pro problems. The quantity to watch is the consult rate, meaning how often the executor uses the advisor tool, a beta feature.